An administrator at a game studio inherits an MCP tunnel that a predecessor created in claude.ai months ago. She wants to expose the studio's build-status MCP server through it, but she can't tell whether the tunnel dates from the early preview.

The tunnel's page in claude.ai answers this. A research preview tunnel shows at least one of these signs:

- The page shows a **Beta** badge.
- The page shows **Beta token**.
- The page has no **Connect tokens** section.

She opens the page and finds no **Connect tokens** section, which marks it as a research preview tunnel. For such a tunnel, the first step is to read the "Upgrading from research preview" guidance for MCP tunnels in Claude Enterprise. Adding the route and the custom connector for the build-status server comes after that.